# How to add a value to a project tag key and check the result

This walkthrough uses the beta organization endpoints of the Claude API. Suppose that a value needs to be on the list of values that belongs to a project tag key. The key's ID replaces `{project_tag_key_id}` in the paths below.

**1. Send the value.** Call the Add Project Tag Value endpoint:

```
POST /v1/organizations/apps/project_tag_keys/{project_tag_key_id}/values
```

**2. Work out which case applies.** What the call does depends on whether the tag key already has the value.

- If the value is not on the list, the call adds it.
- If the value is already on the list, it comes back unchanged.
- If the value is already on the list and archived, it also comes back unchanged, which means that it is still archived after the call.

**3. Read `archived_at` in the response.** Adding a value again leaves an archived value in its archived state. The endpoint's documentation puts it this way: "If it's archived, it stays archived, so check `archived_at` in the response."

**4. View the tag key's values.** The List Project Tag Values endpoint uses the same path with the `GET` method:

```
GET /v1/organizations/apps/project_tag_keys/{project_tag_key_id}/values
```

Its results are sorted by the lower-case form of each value. For example, a value written `alpha` is listed ahead of one written `Beta`, because the comparison is between `alpha` and `beta`.